Work already underway in Claude Code on your computer can be steered from a phone or a browser on a different device. The session stays on your machine, whether it runs in the CLI, Desktop, or VS Code, while you start or direct it through the Claude mobile app or claude.ai/code. This capability is Remote Control, and running `claude remote-control` or `/remote-control` turns it on.